A help-desk vendor sends every client's tickets to the Claude API through the Default Workspace. Some clients qualify for zero data retention (ZDR) under Anthropic's criteria and others don't. A developer has added an internal flag on each request to tell them apart, and plans to leave the routing alone.

Claude Platform separates these groups by workspace, for the models that the vendor's Platform Zero Data Retention terms cover. An organization admin creates one workspace for eligible end customers and another for ineligible ones, then turns on 30-day retention for the ineligible group's workspace. This approach applies on the Claude API, Claude Platform on AWS, and Claude Models on Google Cloud (Anthropic managed), and it depends on the organization having Legacy ZDR.

Neither group belongs in the Default Workspace. On the Claude API, any user whose organization role permits API access can use that workspace.